#skills-over-mcp-wg is the Discord channel of the Skills Over MCP Working Group. That group is part of the Model Context Protocol (MCP) community. It defines how agent skills (rich, structured instructions for agent workflows) are discovered, distributed and consumed through MCP, and it maintains the official Skills extension, `io.modelcontextprotocol/skills`.